**I'm moving from Claude Opus 5 to Opus 5.6 and never set effort. I assume it's still `high` by default?**

That assumption changes with the move. Claude Opus 5 defaults to `high` effort, but Claude Opus 5.6, Claude Sonnet 5.6 and Claude Opus 5.5 default to `medium`. On those three models thinking is always on, and `output_config.effort` is how a Claude API request controls how deep the thinking goes. To request `high` on Opus 5.6, set it explicitly. With the Python SDK:

```python
response = client.messages.create(
    model="claude-opus-5-6",
    max_tokens=16000,
    output_config={"effort": "high"},
    messages=[{"role": "user", "content": "What is 27 * 453?"}]
)
```

Without that line, the request runs at `medium`.